Text that Claude writes can become a fetchable link by passing through one of your own tools. On Claude Platform, the web fetch tool by default trusts URLs in client-side tool results, including those that only repeat Claude's input, such as printed code output, an echoing command or a quoted error message. To close that route for all client-side tools at once, add this to the web fetch tool definition, setting `client_tool_results` to `none`:

```json
"url_sources": { "client_tool_results": { "type": "none" } }
```